**What to tell a model that reads `SKILL.md` files itself**

If an agent lets its model load Agent Skills through an ordinary file-read tool, the model needs three pieces of guidance. A task that matches a skill's description calls for loading the `SKILL.md` at the listed location before proceeding. Relative paths in a skill are resolved against the parent directory of `SKILL.md`. Tool calls use absolute paths. The path rules can be worded like this:

```
When a skill references relative paths, resolve them against the skill's
directory (the parent of SKILL.md) and use absolute paths in tool calls.
```

All three points go in the instruction block beside the skill catalog for file-read activation.